Extended thinking (`thinking.type: "enabled"` with a `budget_tokens` reasoning budget) is deprecated for Claude Opus 4.6 and Claude Sonnet 4.6 on several cloud platforms that serve the Messages API. They are Amazon Bedrock (bedrock-runtime), Claude Platform on AWS, both the Anthropic managed and Google managed versions of Claude Models on Google Cloud, and Microsoft Foundry hosted on Anthropic. The recommended path is adaptive thinking: remove the budget, change the type to `"adaptive"`, and choose an effort level.